**/cold-start-interview**

`/cold-start-interview` is the house cold-start for the Litigation Legal plugin in Claude Cowork. The interview branches by role (in-house, firm associate or solo) and by side (plaintiff, defense or both). It captures risk calibration, landscape and house style, and then writes the practice profile.